Outside counsel reviewing a draft diligence memo has limited time and wants to know which legal citations to check first. The diligence-issue-extraction skill in Anthropic's corporate-legal plugin tells Claude to tag every citation to a statute, regulation, case or regulator action with where it came from. Citations retrieved from a legal research connector get `[Westlaw]`, `[CourtListener]` or the MCP tool name. Web results get `[web search — verify]`, citations recalled from training data get `[model knowledge — verify]`, and those from the virtual data room (VDR), deal-team memos or outside-counsel feedback get `[user provided]`. Document references such as a VDR path, Bates number or filename keep their native form. According to the skill, citations tagged `verify` carry higher fabrication risk and should be checked first, and the tags are never to be stripped or collapsed.